`mcp-us.zoom.us` is the host of Zoom's hosted MCP (Model Context Protocol) server, which the partner-built Zoom plugin for Claude bundles. Through it, AI agents get three kinds of access: semantic meeting search, retrieval of assets linked to a meeting, and retrieval of recording resources. The plugin lives in the anthropics/knowledge-work-plugins GitHub repository, and its `zoom-mcp` skill describes this server.